**Pairing conversation: testing a new prompt against one commit**

Two engineers were preparing a trial run on Claude Managed Agents (beta, `anthropic-beta: managed-agents-2026-04-01`). Their agent, the stored configuration that sessions point at, already existed.

**Priya:** I want a different system prompt for this run only. My plan was a `system.message` in `initial_events`.

**Tomas:** That list won't take it. It accepts `user.message` and `user.define_outcome`, nothing else, and tool results are out too. Validation is all-or-nothing, so one wrong event sinks the lot.

**Priya:** Then `system` at the top of the CreateSession body?

**Tomas:** `system` lives on the agent, along with `model`, `tools`, `mcp_servers` and `skills`. The `agent_with_overrides` form lets one session override any of the five.

```json
{
  "agent": {
    "type": "agent_with_overrides",
    "id": "agent_abc123",
    "system": "Review code tersely."
  },
  "environment_id": "env_abc123",
  "initial_events": [
    { "type": "user.message", "content": [{ "type": "text", "text": "Review the auth module." }] }
  ]
}
```

**Priya:** Do I need a second call to get it going?

**Tomas:** No, `initial_events` starts the agent loop during creation, with up to 50 events.

**Priya:** Next week I may override `model` as well.

**Tomas:** State `effort` inside that override if the level matters. It gets applied there, but the agent's `effort` doesn't follow along, and without one the model runs at its default effort level. Omitting `inference_geo` from it also clears the agent's pin for the session.

**Priya:** And fixing the code at one commit?

**Tomas:** On the `github_repository` resource, use `checkout` with `{type: "commit", sha: "..."}`. A branch is `{type: "branch", name: "..."}`, and leaving `checkout` off gives the default branch.